`option.WithFederationTokenProvider()` is the Anthropic Go SDK option that puts the SDK in charge of the Workload Identity Federation (WIF) token exchange and its refresh loop for the Claude API. Other languages name the same option differently: Java uses `IdentityTokenConfig`, Rust uses `.identity_token()`, C# uses `IdentityTokenProvider`, PHP uses `identityProvider`, TypeScript uses `identityTokenProvider`, and Python uses `identity_token_provider`. On Google Cloud, wherever the option accepts a token provider, give it one that fetches a fresh identity token from the metadata server.